**I'm writing an internal runbook for connecting our cloud accounts to Anthropic. A teammate mentioned a "purpose" question. Which clouds does it apply to, and what are the choices?**

In Anthropic's Verification Portal, the question asks what the account is used for, and it can come up when you link an AWS account or a Google Cloud project. It falls between clicking **I've granted access** and clicking **Verify**. Write it into the runbook as a step that may appear.

There are two answers: **Internal use** (assistants, coding help, or data analysis for you or your team) and **Customer use** (a product or service for people outside your business). Have the answer agreed beforehand, since some access levels require **Internal use** and only Anthropic support can change it later.